In Claude Code, the install target `fhir-developer@healthcare` has two parts: `fhir-developer` is the plugin, and `healthcare` is the plugin marketplace that holds it. That marketplace is added from `anthropics/healthcare` before the plugin is installed:

```
/plugin marketplace add anthropics/healthcare
/plugin install fhir-developer@healthcare
```

What this plugin delivers is the FHIR Developer agent skill, the skill that covers the HL7 FHIR R4 healthcare data exchange standard.